**A 429 that is not rate limiting**

Reading the messages of a very large local session (a session that ran on a user's machine) through the Claude Compliance API can end in HTTP 429 without any request budget being exhausted. No rate limit is behind it, and neither is any cap placed on your organization. This case is named Server busy reading large transcripts, and it appears only on the local session messages endpoint, `GET /v1/compliance/apps/sessions/local/{session_id}/messages`.